# Five misconceptions about getting uniform output from Claude

**"If I want JSON, a careful prompt is the standard route."** For JSON that has to follow a schema, Claude Platform's structured outputs feature is the one to use. Prompting techniques are the fit when the output needs more flexibility than a schema allows.

**"Consistency comes down to one trick."** Anthropic names four prompting techniques: stating the exact format, prefilling the response, constraining with examples, and grounding answers in retrieval. One of them carries a model restriction, since prefilling is not supported on Claude 4.6 and later models or on Claude Mythos Preview.

**"A format specification means JSON."** It can be JSON, XML or a custom template. Whichever notation a developer picks, the aim is a definition precise enough that Claude follows every formatting element the developer requires.

**"Prefilling is just another instruction in the user message."** A prefill goes in the `Assistant` turn. The developer writes the first part of the desired format there, which bypasses the friendly preamble Claude might otherwise place ahead of the content and enforces the structure. This works only on models that support prefilling, a group that excludes Claude 4.6 and later models and Claude Mythos Preview.

**"Without prefilling, structured outputs is the only way forward."** There are two replacements on Claude 4.6 and later models and Claude Mythos Preview. Structured outputs is one, and it is available only on models that support it. System prompt instructions are the other, so a developer whose model lacks structured outputs can still describe the required format in the system prompt.